**When Claude cites one of my retrieved passages, how does my UI know what label and link to display? Does Claude come up with a name for the document?**

You supply both values. Each citation that Claude produces from a `search_result` content block carries the `source` and `title` you put in that block. Choose a descriptive `title`, because that is the name attached to the result. For `source`, any stable string is valid: a URL such as `https://docs.company.com/product-guide`, or an internal identifier such as `kb://article-1234` that your UI can map to a page.

```json
{
  "type": "search_result",
  "source": "kb://article-1234",
  "title": "Product Configuration Guide",
  "content": [{"type": "text", "text": "The default timeout is 30 seconds."}],
  "citations": {"enabled": true}
}
```

A citation drawn from this block identifies `kb://article-1234` and "Product Configuration Guide".